**Stdin request bodies in the `ant` CLI**

Stdin input lets Anthropic's `ant` CLI read a full Claude API request body, written as JSON or YAML. Supply it in one of three forms: a heredoc, a here-string (available in bash and zsh) or a file redirect. All three have the body ready at the moment `ant` starts. These examples create a Managed Agent (beta):

```sh
# heredoc
ant beta:agents create <<'YAML'
name: Research Agent
model: claude-opus-5-6
YAML

# here-string
ant beta:agents create <<<"$body"

# file redirect
ant beta:agents create < agent.yaml
```